The short text that describes a Claude Code slash command in /help, such as `"Review code for issues"`, is set in the command file's YAML frontmatter under the field `description`. A note on which arguments the command expects, for instance `[pr-number] [priority]`, goes in a separate frontmatter field named `argument-hint`. The command-development skill of the plugin-dev toolkit lists both, and one of its sample commands uses them together:

```markdown
---
description: Document file
argument-hint: [file-path]
---
```